Mistakes in code and in math answers can be caught by the model itself if the prompt asks for it. For Claude 4.6 and later models and Claude Haiku 4.5, apart from Claude Opus 5, add a closing sentence such as "Before you finish, verify your answer against [test criteria]," naming the criteria that matter. This self-check technique detects errors reliably, and coding and math tasks are where it helps most.